**GA on all five platforms, yet failing on one endpoint**

Tool search and automatic prompt caching are both marked generally available on the Claude API, Claude Platform on AWS, Amazon Bedrock, Vertex AI and Microsoft Foundry, but a port can still break. Moving `cache_control` from the top level of the request into explicit breakpoints avoids a 400, and calling InvokeModel in place of Converse makes tool search usable. Both changes are required on a single endpoint, Amazon Bedrock's `bedrock-runtime`.